# How MCP Registry Aggregators Order Server Versions

Every MCP server published to the MCP Registry declares a version string in its `server.json` file. The registry recommends semantic versioning (strings such as `1.0.0` or `3.0.0-rc.2`), yet it accepts other formats too, such as the non-semantic date `2025-06-18`, and prohibits only strings that look like version ranges. An MCP Registry aggregator therefore cannot assume that all versions of a server share one format. The MCP Registry is currently in preview, and breaking changes or data resets may occur before general availability.

The versioning recommendations for aggregators are stated at the SHOULD level, not MUST. The first one is that an aggregator attempts to interpret a published version as a semantic version whenever that is possible. The second is a set of four comparison rules, given in this order:

1. A version marked as "latest" counts as the later one.
2. Two valid semantic versions are ordered by semantic versioning comparison rules.
3. Two versions that are both invalid as semantic versions are ordered by published timestamp.
4. A valid semantic version counts as later than a version that is not valid.

The "latest" mark comes from the MCP Registry at publication time. The registry tries to parse the new version as a semantic version and marks it "latest" if appropriate. When parsing fails, the version is always marked "latest".

That behavior matters where the first and fourth rules meet. In a mixed pair, the fourth rule favors the semantic version, but a newly published non-semantic version receives the "latest" mark, and the rule that treats a "latest" version as later is listed ahead of the mixed-pair rule.